On review days Chloe arrives early to read the previous night's channel messages and patch the checkout spec before the meeting. Her teammates work in other time zones, so something has usually changed while she slept.

A scheduled task in Claude Cowork does this pass for her. She asks Claude to set one up, or opens Scheduled in the sidebar, and sets her customized /design-handoff skill (from the Design plugin) to run each morning. An example prompt:

```
Set up a scheduled task for weekdays at 8am: re-read #checkout-redesign and Design/Checkout-Redesign and re-run /design-handoff, updating the spec file and listing any decisions that changed overnight.
```

Each weekday at 8am, the task re-reads the project channel and folder, re-runs the skill, and updates the spec with a list of the decisions that changed overnight.